A nightly Python job at a freight brokerage finds carrier rate sheets in a local folder and summarizes them for dispatchers, who want page numbers beside each figure. The PDFs have no web address, so their contents must go inside the request.

Claude API citations accept a PDF as base64-encoded data. The job reads the bytes, encodes them, decodes the result to a string and passes it in a `document` block:

```python
import base64
import pathlib
import anthropic

client = anthropic.Anthropic()

pdf_base64 = base64.standard_b64encode(
    pathlib.Path("/path/to/document.pdf").read_bytes()
).decode()

response = client.messages.create(
    model="claude-opus-5-6",
    max_tokens=1024,
    messages=[{
        "role": "user",
        "content": [
            {
                "type": "document",
                "source": {
                    "type": "base64",
                    "media_type": "application/pdf",
                    "data": pdf_base64,
                },
                "citations": {"enabled": True},
            },
            {"type": "text", "text": "Summarize this document."},
        ],
    }],
)
```

The API extracts the text itself. A scanned sheet with no extractable text can't be cited.